`messages[-1].content[-1]` denotes the last content block of the most recently appended turn, and it is where the prompt caching breakpoint belongs in a multi-turn Claude API conversation. A breakpoint is set by giving the block a `cache_control` value:

```json
// Last content block of the last user turn
messages[-1].content[-1].cache_control = {"type": "ephemeral"}
```

With the marker there, each subsequent request reuses the entire prior conversation prefix.